Philipp Spiess, a software engineer at Sourcegraph, predicted in Anthropic's case study that users of Cody, Sourcegraph's AI coding assistant, would soon be able to reliably generate code changes, especially with the Claude 3 Haiku model. "Before, no model offered the latency required to make code edits," he said. Spiess reported that Sourcegraph was prototyping features for that use case.